An `async def` function can still hold a sync client, so the function's keyword is not a reliable guide when raw-response code moves to the `anthropic` Python SDK 1.x. In this example the request is not awaited and `client` is sync, so `parse()` is called plainly:

```python
async def handler():
    raw = client.messages.with_raw_response.create(...)  # sync client
    return raw.parse()
```

Await the body read when the accessor hangs off an `Async*` client or the call carries its own `await`. Avoid double-awaiting, and leave `.text` or `.parse()` alone on any object that did not originate from a `.with_raw_response.` call.